Copy and paste produced the second server entry in a summer camp's registration helper. The cabin-assignment server and the meal-plan server now both carry the label `camp`, and a single tool entry points at that label.

The MCP connector, a beta Messages API feature that attaches remote Model Context Protocol (MCP) servers, pairs servers and toolsets by name. Each entry in `mcp_servers` needs a unique `name`, and exactly one MCP toolset in `tools` must refer to it through `mcp_server_name`. A shared name breaks the rule, as does a server with no toolset or with two.

The corrected request fields give each server its own label and its own toolset:

```json
{
  "mcp_servers": [
    {"type": "url", "url": "https://cabins.example.com/sse", "name": "cabins"},
    {"type": "url", "url": "https://meals.example.com/sse", "name": "meals"}
  ],
  "tools": [
    {"type": "mcp_toolset", "mcp_server_name": "cabins"},
    {"type": "mcp_toolset", "mcp_server_name": "meals"}
  ]
}
```